A rule that every new thread should follow, such as which branch to target, needs a place where both those threads and Claude in the project conversation will receive it. In Claude Code Projects (public beta) that place is the project instructions, which serve as each new thread's starting brief. Either ask Claude to update them, or open **Project settings** with the gear in the project header and edit **General > Project instructions** yourself.